A startup's only lawyer has been accused of copying a patented bike lock. She needs to line the patent up against older designs, and she also wants to check the table the other side sent. Patent mode of the `/claim-chart` skill in Anthropic's claude-for-legal repository has three sub-modes, chosen by flag.

`--invalidity` maps claim elements against prior art. It is meant for PLR 3-3 invalidity contentions (PLR stands for Patent Local Rule), IPR/PGR petition exhibits and §102/§103 defenses, so it suits her search through older designs.

`--review` audits a chart someone else produced, which covers the opponent's table.

`--infringement` maps claim elements against an accused product, for PLR 3-1 infringement contentions, IPR/PGR response exhibits and complaint exhibits. A patent owner asserting claims against a product would use that one.